Asking Claude a single question from Go means describing three things: the model, a token limit and the conversation. In the Anthropic Go SDK these go into the `Model`, `MaxTokens` and `Messages` fields of `anthropic.MessageNewParams`. That struct is passed, after a context, to the method `client.Messages.New`, which yields a message together with an error to check.

```go
params := anthropic.MessageNewParams{
	Model:     anthropic.ModelClaudeOpus5_6,
	MaxTokens: 1024,
	Messages: []anthropic.MessageParam{
		anthropic.NewUserMessage(anthropic.NewTextBlock("What is a quaternion?")),
	},
}
message, err := client.Messages.New(context.TODO(), params)
```